**Recognizing a refused fetch among session events**

Suppose a Claude Managed Agents agent (beta header `managed-agents-2026-04-01`) has `ads.example.com` in the `blocked_domains` of its `web_fetch` entry and tries to fetch a page on that host. The call comes back to the agent as an error result. A developer can spot it as an `agent.tool_result` event where `is_error` is `true` and the content names `url_not_allowed`. Search behaves another way: had the same host been excluded by the list on `web_search`, results from it would simply be omitted from what the agent receives.